**Which address blocks Claude Code accepts for an internal gateway network**

Multicast and other reserved space that no network is numbered from, ranges used locally by VPN and NAT64 clients, and documentation ranges are all refused when an administrator declares internal public blocks for Claude Code's cloud gateway login. Acceptable entries are IPv4 CIDR strings between `/8` and `/32`, four at most, clear of private space and of each other. They go in the managed key `gatewayInternalNetworks` (Claude Code v2.1.268 or later). Substitute a real block for this placeholder, which is itself a documentation range:

```json
{
  "gatewayInternalNetworks": ["203.0.113.0/24"]
}
```